**Q: Claude is calling a Google API through our Claude Tag federated connection and reports 403 with `Request is prohibited by organization's policy`. IAM looks right to me. What policy is this?**

That wording is Google's error for a VPC Service Controls perimeter. The token exchange in federated agent access worked and Claude called the API with the exchanged credential, but the perimeter refused the call.

The fix is to add an ingress rule to the perimeter for the API that Claude is calling. If your VPC Service Controls rule lists exact subjects (the agent identities in Claude's tokens), remember that it refuses each new agent until you add that agent's subject, and a new channel usually gets its own agent.